`mail.recipients` lists the addresses that get email from risk detection, the self-hosted Claude Managed Agents feature that flags risky sessions. Email goes out when a daily check finds new high-risk sessions and when risk detection pauses an agent. To stop email for one person, an administrator removes that address from the list and applies the change. The server doesn't start with an empty list, so stopping all email means removing the `mail` section.